Requests to Zoom's Cobrowse SDK endpoints use the base URL `https://api.zoom.us/v2`, and the canonical description of those endpoints is the OpenAPI JSON at https://developers.zoom.us/api-hub/cobrowse-sdk/methods/endpoints.json. Both addresses are recorded in `cobrowse-sdk-api.md`, the Cobrowse SDK API reference that ships with the rest-api skill of the partner-built Zoom plugin for Claude in the anthropics/knowledge-work-plugins repository on GitHub.